"Test the limit" comes with a schedule and a record-keeping step. The builder of a non-promptable Claude offering, whose product enforces restrictions on what end customers send or see, first tries to break the limit ahead of launch. The attempt is repeated after a change to the model, the prompt, or a feature. The builder also keeps a record of the results.